**More accurate clicks through message ordering**

Click accuracy goes up when the model has read what it is looking for before it processes the screen image. That makes ordering a simple improvement for desktop agents built on Claude's computer use tool, with models such as Claude Opus 5.5 on the Claude API. In practice, when you assemble a user turn containing an instruction and a screenshot, the instruction text precedes the screenshot image in that turn's `content` array.